A mobile team lead wants Claude in his team's Slack channel to reach their crash-reporting tool and their app's code. An Owner gave him responsibility for the channel, and he wonders how far he can get without filing a ticket.

He is a channel manager in Claude Tag (Claude working in Slack), a role available on Enterprise. He can create an access bundle for his assigned channel and edit that bundle's connections and plugins, which covers the crash-reporting tool. He can't edit its repositories, domains, or instructions. For the code there is another route: from the channel's `Configure` page he can edit repositories that his own GitHub account is an admin of. The channel's own instructions and default model are also his to change.

Organization and workspace settings are read-only for him, and he can't pair a workspace.